The first commuter to open a transit-help app each morning gets a sluggish reply, while everyone afterward gets a quicker one. The app sends `claude-opus-5-6` a long system prompt and many tool definitions for routes and fares.

That early rider is paying the cache-miss penalty: nothing is in the prompt cache, Claude's store of processed prompt prefixes, so everything is read fresh. Cache pre-warming on the Claude API loads the system prompt or tool definitions into the cache before a user triggers a real request. It can reduce that penalty on the first interaction, lowering time-to-first-token (TTFT) for latency-sensitive applications. The developer sends a Messages API request with `max_tokens: 0`, a placeholder user message and an explicit `cache_control` breakpoint on the last shared block. The lifetime still applies: the default cache needs a new pre-warm at least every 5 minutes to stay warm.